Two inputs go into an extraction call made with the Anthropic Python SDK, and each has a separate slot. The unstructured text is placed in a regular user message, here through an f-string. The description of the wanted fields is a Pydantic class, passed by its name:

```python
import anthropic
from pydantic import BaseModel


class Invoice(BaseModel):
    date: str
    total_amount: float


invoice_text = "Date: 2024-01-15\nTotal: $500.00"
prompt = f"Extract invoice data from: {invoice_text}"

client = anthropic.Anthropic()
response = client.messages.parse(
    model="claude-opus-5-6",
    max_tokens=4096,
    messages=[{"role": "user", "content": prompt}],
    output_format=Invoice,
)
```

That second slot, which makes this a structured outputs request on the Claude API, is the `output_format` parameter of `client.messages.parse()`.